**Q: I'm writing a thin wrapper over the Anthropic Python SDK. Which calls add, read, change and enumerate an organization's external keys, and what types come back?**

A: Those four operations are on the beta resource `client.beta.organization.external_keys`:

- `create(**params)` sends POST /v1/organizations/external_keys.
- `retrieve(external_key_id)` sends GET /v1/organizations/external_keys/{external_key_id}.
- `update(external_key_id, **params)` sends POST /v1/organizations/external_keys/{external_key_id}.
- `list(**params)` sends GET /v1/organizations/external_keys.

The first three each return a `BetaExternalKey`. The listing call returns `SyncPageCursor[BetaExternalKey]`, a page of those objects. For your wrapper, note that an update is a POST to the individual key's path, not a PUT or PATCH. With `client` as your SDK client, the read calls look like this:

```python
page = client.beta.organization.external_keys.list()
key = client.beta.organization.external_keys.retrieve(external_key_id)
```